Three tool names, `tax_filing_options`, `tax_estimate` and `expert_search`, appear together under the Tools heading of a single Claude marketplace listing. That listing advertises estimating tax refunds, discovering filing options and connecting with live tax experts. The plugin to which all three tools belong is Intuit TurboTax, which users can add to Claude from its marketplace page.